**With ML-DSA-65 coming to Anthropic's Access Transparency log, should I plan to rip out our ECDSA verification code?**

Keep it. The ML-DSA-65 key is added next to the ECDSA key and does not take its place. A checkpoint, the signed commitment to the log's contents, carries both signatures when the beta transparency log serves it from February 5, 2027. Checkpoints from before that date have only the ECDSA signature.

What you must do depends on your setup. If you run `axt-verify`, nothing is required, since it checks the signatures from the keys built into your release. If you maintain your own verifier, make sure before February 5, 2027, that it accepts a checkpoint with more than one signature line after the blank line.